**In my logs Claude runs `cat` on a Skill's files. Is that a bug? I expected the platform to inject the content automatically.**

That's the intended mechanism. Claude reaches the content of a triggered Agent Skill with bash, the same commands you would use to navigate files on your own computer. The first command reads the Skill's main instruction file, `SKILL.md`, into the context window:

```bash
cat pdf-processing/SKILL.md
```

If those instructions reference other files, such as `FORMS.md` or a database schema, Claude reads them with additional bash commands. Executable scripts mentioned in the instructions are handled differently: Claude runs them through bash and receives only their output. Just the Skill's `name` and `description` are placed in the system prompt at startup.